**Checks before deploying `disableAllHooks` or similar keys**

*Q: About to push `disableAllHooks` to keep plugin hooks off our SSH hosts. Gotchas?*

A: Two are worth checking first. `disableAllHooks` also turns off the hooks that are defined in the Claude Code managed settings of the machine where you set it, whether that machine is a device running Claude Desktop or an SSH host. If your organization ships its own managed hooks there, they stop too.

The second applies to any of these keys, including `allowManagedHooksOnly` and `disableSideloadFlags`. Introducing new Claude Code managed settings can replace Claude Desktop's policy, sandbox included. Follow Anthropic's procedure "Add a key to Claude Code managed settings" when you add the key.